**Q: After a prompt tweak, my Claude app phrases its answers differently and calls tools in another order. Eval score tanked, yet the answers look right to me. Which one do I believe?**

Suspect the grader, the function that converts an output into a score, whether it is an exact match, a unit test, an end-state check or an LLM judge. If it requires a particular tool-call sequence, particular wording or a specific intermediate step, it is scoring the route, and any model that solved the task in a different valid way gets marked as failing. Rewrite it to grade outcomes: check that the answer is correct and appropriately grounded, and leave the trajectory unprescribed. Then rerun both versions of the prompt under the same grader.